**Our developers run Claude Code through an LLM gateway and the VS Code extension. We applied the unified HIPAA configuration, so they're covered now, correct?**

No, neither setup is covered. Under the unified HIPAA configuration on Claude Enterprise, your Business Associate Agreement covers Claude Code in the terminal only when members sign in with their Claude Enterprise account and Claude Code connects directly to Anthropic.

These remain available but uncovered, so protected health information has to stay out of them:

- Claude Code through a cloud provider, LLM gateway, or custom base URL
- The Claude Code extensions for VS Code and JetBrains
- Claude Code with a Claude Console API key, unless that Console organization has zero data retention (ZDR)